Retention and review of Claude sessions can extend beyond Cowork and Claude Code to the sessions that people hold in Excel, PowerPoint, Word, and Outlook through Claude for Microsoft 365. An organization builds this retention and review itself, on top of an interface that Anthropic supplies. That interface, as the Claude changelog describes it, is the set of local session endpoints in the Compliance API, which became generally available for the Microsoft 365 sessions.